**My TypeScript code sends a message to a Managed Agents session, then opens the event stream, and some early output is missing. Shouldn't the stream replay from the beginning?**

It doesn't replay. The Claude Managed Agents session event stream delivers only events that occur after it opens, so anything emitted between your send call and the stream opening is absent from it. Reverse the order: open the stream first, then send the message while the stream is live. This ordering is called the stream-first pattern.

```typescript
const stream = await client.beta.sessions.events.stream(session.id);
await client.beta.sessions.events.send(session.id, {
  events: [
    { type: "user.message", content: [{ type: "text", text: "Review the auth module" }] },
  ],
});

for await (const event of stream) {
  console.log(event.type);
}
```

A stream can also fail or end before the turn is over, so production code should reconnect until it reads the status that ends the turn.